Game studios using a branching-dialogue generator sometimes disconnect their Claude organization, and the tool's server has no way of noticing. The developer wants to ask in code whether a given studio is still attached.

Claude Platform OAuth (beta) answers this through the user profiles endpoint. A user profile is the record the app created in its own organization to link that customer. The back end puts the profile ID in the path and the app's client ID in `oauth_app_id`, adds the beta header, and authenticates as the app's operator service account, whose access token is in `ANTHROPIC_AUTH_TOKEN` here.

```bash
curl "https://api.anthropic.com/v1/user_profiles/uprof_01HV9Z?oauth_app_id=clid_01ABcDeFgHiJkLmNoPqRsTuV" \
  -H "authorization: Bearer $ANTHROPIC_AUTH_TOKEN" \
  -H "anthropic-version: 2026-10-21" \
  -H "anthropic-beta: user-profiles-search-2026-08-30"
```

The answer is in `connection_status.type`: `connected`, `disconnected` or `not_connected`. Set the token variable only where cURL runs, since the SDK and CLI would use it in place of federation.